Claude Platform serves llms.txt directly under its domain, at https://platform.claude.com/llms.txt. The file is an index of the Claude Platform documentation, optimized for an LLM (large language model). It is classed as a resource for AI ingestion. Its role as an index separates it from the other item in that class, the API primer for Claude ingestion, which is a concise API guide.